**Accepted `event_deltas[]` values on a per-thread connection**

On a session thread stream, `event_deltas[]` accepts `agent.message` and `agent.thinking`, exactly the values the session-level stream accepts. The parameter opts a Claude Managed Agents (beta) connection in to live previews, and any other value returns a 400 error. Every thread of a multiagent session has its own event stream taking this parameter. The resulting `event_start` events, which announce an upcoming event, and `event_delta` events, which carry text fragments for `agent.message`, match their session-level shape.